**Giving Claude many local files at once**

Uploading documents to Claude one by one is unnecessary when they already sit together in a folder on the computer. The entire folder can be handed over, after which Claude reads what is in it and saves its work back into it. This needs the Claude desktop app and a paid plan, and the + menu option that does it is named Add folder.